# Decision guide: bucket and key for Enterprise Frontier Safeguards on Google Cloud

Before turning on Enterprise Frontier Safeguards (EFS, in beta) on Claude Models on Google Cloud (Anthropic managed), you make two resource decisions. Both resources are added on the Claude Console's Data retention page (platform.claude.com/data-controls/retention), with **Organization** selected at the top.

**Do you need a bucket?** Yes. EFS on this platform requires storage that you own.

**Which bucket?** Use a new Google Cloud Storage bucket that serves this one organization and no other. The exception is an organization that already has a bucket, which can reuse it. A new bucket is created and tested before EFS goes on. Choose with care: as soon as a workspace uses the bucket, it is tied to the organization and its storage destination can't be deleted. Plan as though the tie lasts forever, and talk to your Anthropic account team before any move to a different bucket.

**Do you need your own key?** No. The two options compare as follows:

| Option | Preparation | Effect |
| --- | --- | --- |
| Anthropic-managed key | None | The workspace uses it when you supply no key. |
| Customer-managed key | Create it in Google Cloud KMS and register it under **Encryption keys** | Your key encrypts the data, and the attachment is permanent. |

A customer-managed key takes effect for a workspace when you select it under **Encryption key** and then save or create that workspace. Because the attachment can't be reversed, read the limitations of customer-managed keys beforehand.

**Can one key do both jobs?** No. The bucket gets its own key when you create the bucket, and the key that you register with Anthropic for the workspace must be a different one.